A Claude Managed Agent on Amazon Bedrock can have its own Amazon Resource Name (ARN), a fixed string of up to 512 characters that stays the same permanently. That ARN refers to the agent, so it should not be mistaken for an IAM role's ARN. The beta `GET /anthropic/v1/agents` endpoint reports it in `resource_arn`, where null means the agent was created without an ARN.